**Q: Can I just ask a model "is this answer good?" and use it as the grader in my Claude eval?**

That question gives it too little to work with. A model that grades another model's answers is called an LLM judge, and it needs a rubric: a written set of rules stating what counts as correct and what counts as incorrect. Make the rubric detailed and clear. The setup resembles a teaching assistant marking essay questions from a grading guide. In Claude Academy's example eval for Meridian, a fictional engineering consultancy, the judge graded each report's top risk against a rubric, and it cited that rubric when it marked an answer incorrect for turning a reassuring routine note into a risk.